Every output from the legal-clinic plugin for law school clinics is meant to carry four things, whichever skill produced it. It should be labeled as AI-assisted, state plainly where the skill is uncertain, list specific items for the student to fact-check, and include ethical reminders suited to the task. None of the four can be switched off or configured; the plugin treats them as the baseline. The `cold-start-interview` skill in anthropics/claude-for-legal writes these standards into the plugin config under the heading "Output safeguards (applied by every skill)".